**Q: Does the Loops plugin for Claude have a separate tool for each job, like one for contacts and one for emails?**

No, the listed tools are not divided up that way. The Loops plugin's page in the Claude marketplace names four tools:

- `describe`
- `execute`
- `search`
- `teams`

None of the four is named after contacts, mailing lists, transactional emails or events, although the listing says the plugin lets you work with all of those and with everything else available through the Loops API. You make requests by telling Claude what you want done in Loops.